Autodesk Fusion, Infor, Microsoft 365 and Oracle NetSuite are the four systems that Anthropic's manufacturing plugin connects to. The connectors let Claude base its work on a company's own records: existing models in Fusion, purchase orders and stock in Infor, shared folders and inboxes in Microsoft 365, and orders and job costs in NetSuite. The plugin that bundles these four connectors is Claude for Manufacturing.